**The unified HIPAA configuration is now applied to our Claude Enterprise org, so I assume Claude Code cloud sessions are live and covered by our BAA. Right?**

Not from that step alone. Applying the unified HIPAA configuration doesn't turn on Claude Code cloud sessions, cloud scheduled tasks, or Remote Control.

For your Business Associate Agreement (BAA) with Anthropic to cover any of those three features, two conditions must both be true: the unified HIPAA configuration has been applied, and an Owner of your organization has that feature turned on. If the configuration is in place but no Owner has turned on Remote Control, for example, the BAA doesn't yet cover Remote Control. The same test applies separately to cloud sessions and to cloud scheduled tasks.